Read-only credentials in a Claude Tag Bundle are outside the reach of the Claude Tag API's delete operation. They include credentials of a type that the API can't add, and their `read_only` field is `true` (`readOnly` in the Java and PHP SDKs, `ReadOnly` in C# and Go). Delete one of these in claude.ai. Any other credential in the Bundle can be deleted through the API by sending its ID. The Claude Tag API is in beta and available to Claude Enterprise organizations only.